**Scores for models nobody ran**

Pradeep, a consultant preparing a client workshop, opens the notebook for the Claude Cookbook guide "Retrieval augmented generation" (July 2, 2024) and runs its last analysis cell. It prints scores for two older models, although he never ran a comparison.

The cell reads `data/end_to_end_results.json`, a checked-in file holding a recorded run of Promptfoo, an open source LLM evaluation toolkit. That run compared Claude 3 Haiku, labeled "Haiku: T-0.0", with Claude 3.5 Sonnet, labeled "3.5 Sonnet: T-0.0".

To get fresh numbers, Pradeep re-runs the Promptfoo eval. Doing so overwrites `data/end_to_end_results.json` with results for the models listed in `promptfooconfig_end_to_end.yaml`, so he should check which models that config names. If he wants to show the recorded comparison next to the new one at the workshop, he needs to copy the original file before re-running.